**Which credentials the `ant` CLI uses for Bedrock requests**

Requests that the `ant` CLI sends to Claude on Amazon Bedrock are signed with whatever credentials the default AWS credential chain provides. This holds when the latest `ant` version is directed to the `bedrock-runtime` endpoint through `--bedrock-region` or `ANTHROPIC_BEDROCK_REGION`. One exception exists: signing from the default chain happens only as long as a particular environment variable is absent, and that variable is `AWS_BEARER_TOKEN_BEDROCK`.